**Showing a backgrounded web call in your UI (TypeScript Agent SDK)**

To get a `priority: 'now'` message to Claude, Claude Code v2.1.287 or later can push an in-progress WebSearch or WebFetch call into the background. The call continues and Claude gets its outcome after completion, but your app sees no further `tool_result` for that `tool_use_id`. A UI with one row per tool call therefore shouldn't wait for another result; it should flag the row as backgrounded straight away. The signal is the `SDKUserMessage` holding the call's `tool_result`, whose `tool_use_result` is set to this value:

```typescript
{ detachedToolCall: true }
```